Get a workspace location floor map is the one Zoom API that the classic OAuth scopes reference in the partner-built Zoom plugin for Claude lists under `workspace:read` and leaves out of `workspace:read:admin`. The remaining six APIs of `workspace:read`, such as List workspaces and Get a desk assignment, are listed under both the non-admin scope and the account-level admin scope.